**Why some tool calls run, some wait and some are denied on Bedrock**

An agent in the Claude Managed Agents beta on Amazon Bedrock may execute one built-in or MCP tool call unapproved, pause on another, and have a third denied. That mix appears when you leave the permission policy out of the toolset's `default_config`, and the policy behind it is `auto`. If you set nothing and every call pauses for your approval, the fallback is in effect: the agent toolset and MCP toolsets get `always_ask` wherever `auto` isn't available.